`strict: true` on a Claude API tool definition, known as strict tool use, enforces the tool's JSON Schema and works with twenty models:

- Fable: `claude-fable-5-2`, `claude-fable-5-1`, `claude-fable-5`
- Mythos: `claude-mythos-5-2`, `claude-mythos-5-1`, `claude-mythos-5`, `claude-mythos-preview`
- Opus: `claude-opus-5-6`, `claude-opus-5-5`, `claude-opus-5`, `claude-opus-4-8`, `claude-opus-4-7`, `claude-opus-4-6`, `claude-opus-4-5-20251101`
- Sonnet: `claude-sonnet-5-6`, `claude-sonnet-5-5`, `claude-sonnet-5`, `claude-sonnet-4-6`
- Haiku: `claude-haiku-5-5`, `claude-haiku-4-5-20251001`

Its type-safety guarantee applies to responses with the stop reason `tool_use`.